In Claude Cowork the agent runs from a plugin cache directory, not from the user's project, so its current working directory is the wrong base for finding a project file. This matters when Claude looks for `.claude/brand-voice-guidelines.md`, the local brand guidelines file used by Tribe AI's Brand Voice plugin. The path has to be resolved against the user's working folder instead, and if the user has no working folder set, the file check is skipped. The plugin's brand-voice-enforcement skill states both instructions.